**An SDK error on a large non-streaming Claude request**

A `ValueError` in Python, an `AnthropicError` in TypeScript, an `ArgumentError` in Ruby, or an error in Go or Rust can come from the SDK rather than from the Claude API. These SDKs reject a request that doesn't stream and asks for more than 21,333 tokens through `max_tokens` (`MaxTokens` in Go). The API itself imposes no equivalent restriction. With the CLI or the C#, Java and PHP SDKs, nothing is raised for models on the Claude models list, so the call proceeds until it reaches its timeout.